**Doesn't `body=` on the Anthropic client's low-level methods work out for itself whether I passed JSON data or bytes? I'm on the Python SDK, version 1.x.**

Not on 1.x. For `client.get`, `client.post`, `client.put`, `client.patch` and `client.delete`, the `anthropic` Python SDK now serialises whatever you give to `body=` as JSON, every time. Passing raw `bytes` there was a 0.x usage, and the upgrade breaks it.

A separate argument, `content=`, carries payloads that must go out unchanged. Two kinds of value belong in it: raw `bytes`, and iterators used for streaming uploads. Calls whose `body=` holds data meant to be JSON need no edit.

```python
client.post("/v1/example", content=b"raw payload", cast_to=httpx2.Response)
```